A high school science teacher wants Claude to follow her usual method for turning lesson notes into lab handouts, but she is unsure how to set that up. Her colleague in the district office has a much more involved process to capture, with many steps.

Both of them need to create a skill, meaning a repeatable workflow taught to Claude, and Anthropic's December 18, 2025 update describes several routes. The teacher can describe what she wants and let Claude help build the skill. If she already knows how to phrase her method, she can write the instructions directly instead. For complex workflows like her colleague's, there are two further options: uploading skill folders or using the skill-creator. In every case, skills require Code Execution and File Creation to be enabled.